**What's missing from Claude Platform on AWS if I hold its preserved thinking models up against the Claude API's?**

Just the two Mythos models. The Claude API lists nine models with preserved thinking, the feature that determines which thinking blocks Claude can use from earlier turns. Remove Claude Mythos 5.2 and Claude Mythos 5.1, and you have the list for Claude Platform on AWS.

The seven that remain are Claude Fable 5.2, Claude Fable 5.1, Claude Opus 5.6, Claude Opus 5.5, Claude Sonnet 5.6, Claude Sonnet 5.5, and Claude Haiku 5.5. Claude Platform on AWS lists those seven for the Messages API and for Managed Agents.